**Pre-mortem: four ways a Claude Managed Agents custom tool launch could fail**

Custom tools are executed by your application after the session emits `agent.custom_tool_use`. Imagine that the launch went badly, and work back to the causes.

**A denied call ran.** The team set `always_ask` on a tool while an older SDK's session tool runner or environment worker still served it. Older SDKs can execute every call, denied ones included. *Prevention:* adopt the latest SDK before setting `auto` or `always_ask`. It holds an `ask` until your code sends `user.tool_confirmation`, and the new fields' types need that release too.

**The permission field was missing.** The agent ran on Amazon Bedrock or on a self-hosted Claude Managed Agents server, and none of its custom tools had a `permission_policy`. Its events arrived with no `evaluated_permission` for the client to check. *Prevention:* give at least one of the agent's custom tools a `permission_policy`.

**The client stopped making progress.** It approved a call and then paused all work until the server echoed its `allow` on the stream. That echo can be delayed until the turn's earlier tool calls are answered, and the client had stopped answering them. *Prevention:* handle earlier calls without waiting for the echo.

**A reconnect answered the wrong set of calls.** The client replayed every call that it remembered. *Prevention:* for a paused session, take the calls from `stop_reason.event_ids` on the latest `session.status_idle`, then leave out any whose thread has terminated or that shows a result you did not send. Allow for async tools, where the latest idle event might omit a waiting call.